How can a gateway learn all the rate limits that govern one Claude workspace without calling two endpoints and merging the answers? The workspace list endpoint of the Rate Limits API (`/v1/organizations/workspaces/{workspace_id}/rate_limits`, called with Admin API credentials) can return overrides and organization-inherited values together. The switch for this is the optional query parameter `include_inherited`, passed as `include_inherited=true`. Inherited values are omitted unless you ask for them, because the default is `false`. Sending something that isn't a boolean produces a 400 error.